**Q: When is basic JIT not enough for a Claude org? Trying to decide whether to bother with group mappings or SCIM.**

Basic Just-in-Time (JIT) provisioning adds users at first login with the User role by default. The additional provisioning configuration, described in the "Set up JIT or SCIM provisioning" guide, is for Claude organizations using single sign-on that have one of three needs:

- Assigning roles or seat tiers automatically based on group membership in the Identity Provider (IdP).
- Using SCIM directory sync for automatic provisioning and deprovisioning.
- Managing access across multiple organizations, for example a Team or Enterprise organization and a Claude Console organization linked to the same parent, where you need to control which users are provisioned to each.